Claude Code 2.1.341 changed auto mode, claude.ai connectors and MCP sign-in. Auto mode tells Claude to stop only the programs that it started, unless the user asks it to stop another. In claude.ai connectors that an organization limits, tools without a setting of their own ask before every use. MCP sign-in picks its local port differently than before, so if a provider accepts only one port, it should be set with `--callback-port`.